At a 3 p.m. meeting, Priyanka asked a supplier why the revised quote had never arrived. The supplier pointed out that he had emailed it at eleven. Her prep note, posted that morning, had still listed the quote as outstanding.

That note came from a meeting-prep routine in her direct message (DM) with Claude Tag, where Claude posts a note each morning for each meeting on that day's calendar. Claude builds it from the event, her email and Slack threads with the attendees, and her documents. The note reflects what existed when it posted, and the other person may answer afterward.

The fix is a short check. Before raising an open item in the meeting, Priyanka should open the thread or email that the note cites and look for a newer reply. In this case, opening the cited email would have shown the supplier's quote.